# Accounts and signing out in Claude Code

Several Claude Code behaviors depend on which account is in use and on whether anyone is signed in. Version 2.1.348, released on December 15, 2026, changed four of them.

The first concerned a chat that moves between kinds of account. VS Code and `claude -p` were changed to stop before a Claude plan's chat continued on a Console API key. Each has its own way forward. In VS Code it is the `/fork` command, and `claude -p` accepts either `--fork-session` or `--allow-account-switch`.

The second reached across a container boundary. When a container mounts `.credentials.json`, signing out inside it was changed to sign out the host as well, and to erase the host's saved plugin secrets. A sign-out in such a container therefore affects more than the container.

A third change linked signing out to Remote Control. In VS Code, signing out began to turn off Remote Control in open chats too. After signing in again, the user runs `/remote-control` to turn it back on.

The last one affected telemetry for people who are signed in to Claude. OpenTelemetry data on cost, tokens and API requests began to name third-party plugins and their skills. One environment variable keeps those names out:

```bash
export OTEL_LOG_TOOL_DETAILS=0
```